A gardening app's Python developer keeps a hand-written JSON schema beside every function Claude can call. Whenever she renames an argument, the schema drifts out of date.

The Anthropic Python SDK removes the duplicate. For the tool runner, a beta helper that executes tools when Claude calls them, a tool is an ordinary function marked with the `@beta_tool` decorator. The decorator reads the function's arguments and docstring and derives the JSON schema from them. She supplies type hints and an `Args:` section describing each parameter:

```python
import json
from anthropic import Anthropic, beta_tool

client = Anthropic()


@beta_tool
def get_weather(location: str, unit: str = "fahrenheit") -> str:
    """Get the current weather in a given location.

    Args:
        location: The city and state, e.g. San Francisco, CA
        unit: Temperature unit, either 'celsius' or 'fahrenheit'
    """
    return json.dumps({"temperature": "20°C", "condition": "Sunny"})
```

After the change, the function definition is the only place where her arguments are described.